An automation engineer watching a Claude session sees a Python command run before any design scores are read. He wants to know what it is for and whether it ran from the right directory.

The `trade-study-report` skill in Claude for Manufacturing tells Claude to find the plant setup first. The command is:

```
python3 -I <this skill's folder>/../../shared/scripts/plant_setup.py find
```

It is to be run from the task's own folder, and the instruction is explicit: never `cd` into the plugin. After the command, the skill has Claude do the `setup_page_first` step, then read the profile at `profile_path` and any rate at `rates_path`, following `../../shared/replies.md`.

The engineer can therefore check two things: that the working directory stayed in the task's folder, and that the steps followed that order before the trade study matrix was loaded.